Revised forecasts are a required part of a quarterly earnings update: new numbers for this year and next year, shown against the old ones, with the reasons for each change. Company guidance is handled according to whether it exists. If management gave guidance, the changes are analyzed and quantified; if it gave none, the absence is stated outright. Leaving estimates un-updated or ignoring guidance both count as common mistakes in best-practices.md, the guide for the earnings-analysis skill in Anthropic's earnings-reviewer plugin on GitHub (anthropics/financial-services).